`POST /v1/organizations/telemetry_destinations/{destination_id}` is the beta Update a Telemetry Destination endpoint of the Claude API. It edits an existing telemetry destination, which is an OTLP/HTTP endpoint that receives an organization's OpenTelemetry spans. A call can change the destination's settings, its state, or which workspaces it covers. The single path parameter, `destination_id`, is a string holding the destination's ID, and such IDs take the form `tdst_...`.